**Q: People keep telling me to compare my Claude API speedup against "the noise". Where does that number come from? I'm new to benchmarking.**

You produce it yourself. Run your current, unchanged setup on the eval twice. Nothing differs between those two runs, so whatever gap appears between them is the noise floor. A change has to beat that gap before you can read it as real, which is why a comparison needs enough repeats for the noise to show.

Repeats are billed, and the budget may not cover them on the whole eval. In that case, use a slice of the eval's tasks. A result from a slice gets reported as a direction, such as "faster", and not as a number of seconds or a percentage.